**Q: The Allow button on bash commands is misbehaving in my assistant-ui Managed Agents quickstart. How do I narrow it down?**

Go by the symptom. If approving does nothing, the likely causes are two servers on port 3000 or a raced confirmation. Check `lsof -ti:3000 -sTCP:LISTEN`, look for a 400 on `/confirm`, and re-open the chat to re-fold the current `requires_action`, the stop reason a session reports while it waits for approval.

If the gate reappears after you click, the optimistic settle rolled back because `/confirm` failed. Read the response body, which names the real error.

The error `400 no non-archived thread is waiting on tool_use_id` means confirmations were sent one at a time and raced. They must be batched into a single `events.send`.